CData Connect AI has a listing in the Claude marketplace at claude.com/marketplace/plugins/cdata-connect-ai. Its tagline reads "Managed MCP platform for 350 sources", where MCP stands for Model Context Protocol. The page offers an "Add to Claude" option, which opens in a new tab, and it goes on to describe the product and name the tools that it provides.